# Self-test: Enterprise Frontier Safeguards storage

Try each item before reading its answer. The topic is customer-owned storage, part of Enterprise Frontier Safeguards (EFS).

**1. Which feature keeps a workspace's data out of Anthropic-managed storage, and which bucket types does it accept?**
Customer-owned storage does this by placing the data in a bucket in your own cloud account, on either Amazon S3 or Google Cloud Storage.

**2. True or false: EFS is generally available.**
False. EFS is in beta. It is offered under your agreement with Anthropic, for example the Internal use only terms, the Commercial Terms of Service, and the Service Specific Terms.

**3. Name the platforms that customer-owned storage covers.**
There are three: Claude Platform, Claude Platform on AWS, and Claude Models on Google Cloud (Anthropic managed). Each has its own statement of what has to go into your bucket, so a rule learned on one may not carry over.

**4. A workspace on Claude Platform sends only Sealed Safety Data (prompts, responses, and model reasoning, encrypted in Anthropic's format) to its bucket. Is that allowed? What about on Claude Models on Google Cloud (Anthropic managed)?**
It is allowed on Claude Platform, where the bucket is mandatory for Sealed Safety Data and optional for Transcripts (readable copies of prompts and responses) and Safety Cases. It is not allowed on Claude Models on Google Cloud (Anthropic managed), where Transcripts and Safety Cases need your bucket too.

**5. What does Anthropic charge for customer-owned storage?**
Nothing. Expect charges from your cloud provider instead, for storage, reads, writes, and key operations, and for network transfer where it applies.